**Handling history under `"between_tools"` on Claude Sonnet 5.5**

`"between_tools"`, the Claude Sonnet 5.5 thinking type that replaces `"disabled"`, has no `drop_block` mode for discarding `thinking` blocks after an edit. A Claude API client using it should keep the history append-only, or strip the thinking blocks from the edited turn on. On a request that gets no error, the beta header alone still lists, as `thinking_mismatch_allowed`, the blocks that failed the prefix check (the test that the conversation before a block is unchanged).